`webinar:write:registrant`, `webinar:read:registrant`, `webinar:read:list_registrants` and `webinar:delete:registrant` are granular OAuth scopes for Zoom webinar registrant endpoints, according to the granular-scopes reference in the Zoom plugin from Anthropic's knowledge-work-plugins repository. In that order, they belong to Add a webinar registrant, Get a webinar registrant, List webinar registrants and Delete a webinar registrant. Each of the four is also listed with an `:admin` variant and a `:master` variant.